**Mixed versus per-user raw audio in the Zoom Video SDK on Linux**

Raw audio reaches a bot in two forms in the Zoom plugin's Linux session-join example: all participants mixed together, or one user at a time. Code that must know whose audio it has uses the per-user form, since that callback also passes an `IZoomVideoSDKUser*`. Both forms carry the audio in an `AudioRawData*`. Mixed audio arrives in `onMixedAudioRawDataReceived`, and per-user audio in `onOneWayAudioRawDataReceived`.

```cpp
virtual void onMixedAudioRawDataReceived(AudioRawData* data_) override;
virtual void onOneWayAudioRawDataReceived(AudioRawData* data_,
                                         IZoomVideoSDKUser* pUser) override;
```